Four agents cooperate in one session of an insurance-claims tool, and the lead developer has been adding up their lists of packaged know-how, 140 entries each, fearing that 560 is too many.

In Claude Managed Agents (beta, header `managed-agents-2026-04-01`), these packages are skills: reusable, filesystem-based resources that are attached when an agent is created. Each session supports up to 500 skills. The count is the deduplicated set across every agent in the session, so a skill shared by several agents counts once.

Suppose 100 of the 140 entries are common to all four agents and 40 are unique to each. The session then holds 260 distinct skills, which is within the limit. The number is still worth trimming, because mounting more skills lengthens the session sandbox's start time.